**`event.type`, `content_block.type`, `delta.type`: which do I check when?**

*Three different `.type` fields in Claude's stream events, and I keep mixing them up. Python SDK. Help.*

Check `event.type` first, since it tells you where to look next. On a `content_block_start` event, the kind of block (such as `thinking` or `text`) is in `event.content_block.type`. On a `content_block_delta` event, which carries an increment of content, the kind is in `event.delta.type`: a `text_delta` holds `event.delta.text`, and a `thinking_delta` holds `event.delta.thinking`. With `stream` opened from `client.messages.stream(...)`:

```python
for event in stream:
    if event.type == "content_block_start":
        print(event.content_block.type)
    elif event.type == "content_block_delta":
        if event.delta.type == "text_delta":
            print(event.delta.text, end="", flush=True)
        elif event.delta.type == "thinking_delta":
            print(event.delta.thinking, end="", flush=True)
```

Thinking text is empty by default on Opus 4.7+, Sonnet 5+, Fable 5/5.1/5.2 and Mythos 5/5.1/5.2 unless `thinking` includes `"display": "summarized"`.